**Q: No attorney on hand. Does privacy-legal say where to find one?**

Yes, for users who say during setup that they lack regular attorney access. The `cold-start-interview` skill of the privacy-legal plugin, in Anthropic's claude-for-legal repository, calls your professional regulator's referral service the fastest starting point for finding a licensed legal professional. It lists the state bar in the US, the SRA or Bar Standards Board in England & Wales, the Law Society in Scotland, Northern Ireland, Ireland, Canada or Australia, or your jurisdiction's equivalent, and notes that many offer free or low-cost initial consultations. Small businesses are also pointed to local law school clinics and SCORE mentors, and individuals to legal aid organizations, which the skill says cover many practice areas.